**What does the design-space-explore skill in Claude for Manufacturing actually do?**

design-space-explore is a skill in the Claude for Manufacturing plugin, published in the anthropics/claude-plugins-official GitHub repository. It generates a batch of CAD variants directly in Autodesk Fusion by taking a model the engineer already has and applying changed parameter values to it, such as a different wall thickness. Two limits define it. It never designs a part from scratch, and it never overwrites the base model. Each variant is created as a new document with a clear name, so the original file is left as it was. The plugin's README describes the project as a reference implementation that is not actively maintained or monitored.